# Decision Guide: Change the Running Session or Start a New One?

A Claude Agent SDK session started with streaming input (messages sent over time) accepts some changes while it runs. Match your goal to the mechanism.

| Goal | Mechanism | Languages |
| - | - | - |
| Use a specific other model | `setModel("claude-opus-5")` / `set_model("claude-opus-5")` | TypeScript, Python |
| Use Claude Code's default model | `setModel()` / `set_model()` with no argument | TypeScript, Python |
| Apply a setting at runtime | `applyFlagSettings()` | TypeScript |
| Save a setting for later sessions | `updateSettings()` | TypeScript |
| Run in another directory | a new session with a different `cwd` | TypeScript, Python |

**Model changes.** Omitting the argument does not restore the model from your options. It selects Claude Code's default. A switch can also affect permissions: a session in auto mode drops to `default` mode when auto mode doesn't support the new model.

**Runtime or file.** The two TypeScript methods serve different purposes:

```typescript
await session.applyFlagSettings({ effortLevel: "high" });
await session.updateSettings("localSettings", { outputStyle: "Explanatory" });
```

Here `session` is the object returned by `query()`. The first call applies a setting at runtime. Its keys come from settings files, not from the options object, and its reference lists the schema and the keys that take effect mid-session. The second call writes one allowlisted key to a settings file. The `Explanatory` output style then persists for the project's later sessions that load `local` settings. Its reference names the key that each settings source accepts, when it takes effect, and the version requirements.

**Directory changes.** The `cwd` option, which defaults to your process's working directory, picks where a session runs. Moving elsewhere calls for another session.